**Who is responsible for an AI-assisted message?**

Responsibility for a message stays with the person who sends it, even when AI helped with the communication. Nor should a sender expect the reader to spend longer on the text than went into writing it. These two points open a 7-minute lesson in Claude Academy's beta course AI Fluency for Scientists. It is number 20, titled "Write with AI, and stay accountable for what you send."